**Q: We have long-running chats on Claude Fable 5.2. Is it safe to swap the advisor's model halfway through one? It seems like a tiny config tweak.**

It counts as an edit to `tools`, so make it in new conversations. Claude Fable 5.2 and Claude Mythos 5.2 run a prefix check, which tests whether anything before a thinking block (`system`, `tools`, earlier messages) changed after the model produced it. Once the `model` of the advisor tool (beta) changes, a request that returns earlier thinking blocks fails that check with a 400 error.

To continue anyway, send the `thinking-binding-controls-2026-08-01` beta header and set `thinking.block_binding.prefix_mismatch_behavior` to `"drop_block"`:

```json
{
  "thinking": {
    "type": "adaptive",
    "block_binding": {"prefix_mismatch_behavior": "drop_block"}
  }
}
```

The affected thinking blocks are then dropped, which can raise output tokens, so treat this as a stopgap.